An address like `inference-worker@my-project.iam.gserviceaccount.com` is easy for people to read, but someone could delete that Google service account and later create a new one with the same address. The account's opaque numeric unique ID is never reused by Google. For that reason, a federation rule that grants a Google Cloud workload Claude API access through Workload Identity Federation (WIF) should check both values. In the Google identity token, the address is the `email` claim and the numeric ID is the `sub` claim.